**Briefing: the OpenAlex connector for research offices, libraries and funders**

**What it is.** The OpenAlex connector gives Claude access to OpenAlex, an open index of scholarly research. Its Claude marketplace listing says that, beyond literature search, the connector answers the questions that research offices, libraries and funders ask.

**Output profiles.** A single call can profile the output of an institution, a funder or a topic. The profile covers five things:

- volume, broken down by year and by type
- the open-access share
- the share that falls in the top 10% most cited
- the strongest fields
- the top collaborating countries and institutions

**Finding people, journals and companies.** The listing gives three examples of lookups. Claude can find the researchers at a university who work on a topic. It can find the open-access journals in a field that charge no fees. It can also find the companies in a country that are publishing on a technology.

**Who is behind the data.** OurResearch, a nonprofit, maintains the OpenAlex data. The license is CC0.

**Access and cost.** A user signs in with a free OpenAlex account, and usage draws on that user's own API budget. The free allowance is $1 of usage each day. Prepaid usage or a plan provides more than that.